Before sending a figure to leadership, a chief of staff wants to know where it came from, how current it is and which team stands behind it. Anthropic's warehouse skill skeleton, shared in its June 3, 2026 article "How Anthropic enables self-service data analytics with Claude," requires every answer to end with a provenance footer carrying that information:

```
> **Source:** [semantic layer | governed table | raw exploration] ·
> **Confidence:** [tier] · **Reviewed:** [reviewer ✓, round N] ·
> **Freshness:** [max date in the data] · **Owner:** [owning team]
```

Source names one of three origins, Confidence gives a tier, Reviewed shows the reviewer and round number, Freshness is the max date in the data, and Owner is the owning team. Anthropic says the footer doesn't make the answer more correct, but it helps the consumer judge how much to trust the response.